A property-management tool gives its agent functions for looking up leases, booking repairs and issuing refunds. The first version runs whichever function the agent names, straight away. The developer now wants to know, for each request, whether to go ahead, check with a manager or hold off.

Claude Managed Agents puts that answer on the request. Each call to a custom tool (a function your client executes) arrives as an `agent.custom_tool_use` event, and its `evaluated_permission` field is `allow`, `ask` or `deny`. The event's `name` identifies the tool, and `input` holds the arguments. Permission policies on custom tools need Python `anthropic` 2.19.0 or later.

```python
if event.type == "agent.custom_tool_use":
    match event.evaluated_permission:
        case "allow":
            ...  # run event.name with event.input, send the result
        case "ask":
            ...  # send a confirmation; run only if approved
    # deny: do nothing, the server answers
```